Claude's monthly recap, the Reflect page that summarizes your usage on Free, Pro, Max and Ultra plans with memory on, can be viewed without counting toward your plan's usage limits. The page also offers suggestions. If you start a conversation from one of them, that conversation counts toward your usage like any other chat with Claude.